**I went to apply for Enterprise Frontier Safeguards and there's no form, only an "Accept terms" button. Is something broken? And how would I know an application actually went through?**

Nothing is broken. When Anthropic's Verification Portal shows a button like **Accept terms** or **Set up organizations** where the application would be, your company is already eligible for the Enterprise Frontier Safeguards (EFS, in beta) program. Move on to the Finish setup step.

For companies that do submit, the confirmation is **In review** on the application's page. If a message appears instead saying that the organization isn't eligible yet, the portal never sent the application, so there is no decision to wait for.